**Q: Quick rule of thumb for whether a Claude API call belongs in `ant` or in my app's SDK code?**

Ask how often the call runs. Anything that happens once per deploy, or ad hoc when you sit down at a terminal, fits Anthropic's `ant` CLI. Typical examples are `ant apply`, `list`, `retrieve`, `archive` and running with `--debug`.

Anything that happens on every task or every turn fits the SDK inside your application code. Typical examples are `sessions.create()`, `events.stream()` and `events.send()`.

So archiving an agent you've retired is a CLI job, while starting a session each time a job arrives is an SDK job. Both tools reach the same API, which makes cadence a guide to placement and not a restriction.